The workspace ARN identifies a workspace resource in AWS IAM for Claude Platform on AWS. It has this format:

```text
arn:aws:aws-external-anthropic:{region}:{account-id}:workspace/{workspace-id}
```

The `{region}` segment is always filled in, and its value is the region to which the workspace is bound. The `{workspace-id}` segment holds the tagged workspace ID, which has the form `wrkspc_...` and is identical to the value passed in the `anthropic-workspace-id` header.